**Okay, so I've got a campaign contact list in Zoom Contact Center, and now I need to put people on it and fix up their records later. Where do those calls go?**

They go to the list's `contacts` sub-path, `/contact_center/outbound_campaign/contact_lists/{contactListId}/contacts`. A GET there lists the contacts on that campaign contact list (`listCampaignContactListContacts`), a POST creates a contact (`createCampaignContactListContact`), and a PATCH updates a batch of contacts (`Updateabatchofcontactsonacampaigncontactlist`).

To work on one person, append `/{contactId}`. GET then retrieves that contact (`getCampaignContactListContact`), PATCH updates it (`updateCampaignContactListContact`) and DELETE removes it (`deleteCampaigncontactListContact`, with a lowercase "c" in the first "contact"). These operation IDs appear in the Contact Center reference of the partner-built Zoom plugin for Claude.